TextToQuant, the Claude marketplace plugin that backtests plain English trading strategies, attaches honesty flags to its graded reports. An honesty flag is a warning about a weakness in the backtest. The plugin's listing names three examples: zero fees, missing stops and thin sample. The same listing gives the reason for including them, which is "so a result is never over-trusted."